Harness Loop by Thinh Le, a plugin in the Claude marketplace, includes five stage skills, each tied to a numbered stage of its process for AI coding agents. `harness-ui-design` is stage 1, `harness-tech-design` is stage 2, `harness-write` is stage 3, `harness-review` is stage 4 and `harness-verify` is stage 5. The order runs from design through implementation to checking.